Some jobs call for several viewpoints: marketing copy, documentation or creative writing approached in more than one way, or an analysis examined through different lenses. Other jobs can't be divided into steps until the particular problem is known. For all of these, the Claude Cookbook (recipe dated December 19, 2024) points to a design in which a central LLM chooses the subtasks at runtime and delegates them to other LLMs. That design is the orchestrator-workers pattern.